A record that is legitimately one-sided is not a data problem, so it gets no row number, stays out of the count, and is shown solely under "Checked, nothing wrong", following the Data problems table. That changes when its `contradicted_by` field is set: it then joins the numbered table, is counted, and reads "one-sided, contradicted by" the record named. Type and dates determine the classification, and a familiar part number does not. These are the class 6 rules of the `morning-plant-pulse` skill in Claude for Manufacturing.